**Q: Exact wording, please: what do I tell Claude Fable 5.1 so it stops fetching unrelated things turn by turn?**

Put this sentence at the end of the current request:

```text
First privately list what you need next; then request every item that doesn't depend on another's result in this one response.
```

The sentence asks Claude Fable 5.1 to work out its upcoming needs and then batch the independent tool calls, the ones that don't need another call's output, into a single response. It is aimed at agent loops such as custom coding agents, bash-and-editor harnesses, and computer use, where the model might otherwise issue implied calls one per turn. Because it belongs at the end of the current request, you add it again each time you send tool results back.